**`resolution`, `resolved_at` and `created_at` in `SpendLimitIncreaseRequest`**

`resolution` is the field of the Claude API's `SpendLimitIncreaseRequest` object that describes how a spend limit increase request was resolved; it is `null` for as long as the request is pending. Two timestamps accompany it. `created_at` is a string in date-time format, and `resolved_at` is either a date-time string or `null`. An excerpt from an example response shows all three:

```json
{
  "created_at": "2019-12-27T18:11:19.117Z",
  "resolution": {
    "type": "decision"
  },
  "resolved_at": "2019-12-27T18:11:19.117Z"
}
```